Late on a Friday, an IT administrator at a design agency needs to take one credential out of a Claude Tag Bundle. It is a one-off job, and she would rather run a single terminal command than build a tool.

The beta Delete Bundle Credential endpoint of the Claude API can be called with curl. She sets `BUNDLE_ID` to the Bundle's identifier (it starts with `capp_`), `CREDENTIAL_ID` to the credential's identifier (it starts with `apc_`) and `ANTHROPIC_API_KEY` to her key, then runs:

```bash
curl https://api.anthropic.com/v1/organizations/claude_tag/bundles/$BUNDLE_ID/credentials/$CREDENTIAL_ID \
    -X DELETE \
    -H 'anthropic-version: 2026-10-21' \
    -H 'anthropic-beta: experimental-claude-tag-2026-10-21' \
    -H "Authorization: Bearer $ANTHROPIC_API_KEY"
```

The command deletes the credential and the host access it gave, with no way to undo it. Claude Tag stops sending the credential within about a minute, though the secret is not revoked at the service.